**Q: Command to put a remote MCP server on my claude.ai account from Claude Code?**

A: Use the `--web` option of `claude mcp add`:

```
claude mcp add --web
```

Run it with two pieces of information: a name and the server's https:// address. Claude Code then adds that remote MCP server to your claude.ai account as a connector, which is an MCP server attached to the account itself. You finish the process on claude.ai, which Claude Code usually opens in your browser; otherwise it prints a link. The option was announced on Dec 3, 2026, and is available to people signed in with claude.ai on Pro, Max, Ultra, Team, and Enterprise plans, in eligible setups.